**Values of `classifier_verdict` in Cowork monitoring**

`classifier_verdict`, on Cowork's `tool_decision` OpenTelemetry event (Team and Enterprise plans, Claude Desktop 3.1623.0 and later), reports on the classifier used by Auto mode, shown as **Automatically approve**. It takes one of four values:

- `"allow"`: the classifier approves the call.
- `"block"`: the classifier blocks the call. A check that fails partway through can also end this way.
- `"no_verdict"`: the check runs but gives no usable verdict, so Cowork denies the call.
- `"unavailable"`: the check can't run or finish, for example because the request to the classifier fails, so Cowork denies the call.